Tell the agent that a Claude Managed Agents session runs to report anything that failed during a workflow run (beta), because the final status may not reveal it. A failed agent is usually tried one more time by the server on a new thread, and the other agents carry on meanwhile. After a second failure, the workflow program either lets the run end or handles the problem. In the handled case, the run can still finish as `completed`.